**Q: No QuickBooks, no Gmail, nothing connected. Can I still use invoice-chase?**

You can. The invoice-chase skill in Anthropic's Small Business plugin works with no connector at all, a connector being a link to an outside tool such as a ledger, payment processor or mailbox. You supply a CSV file of your accounts receivable (AR), the amounts customers owe you, and the skill returns drafted reminders. Its own summary of this path is "an AR CSV in, drafted reminders out". Without a mail connector, the skill's route is draft only: the reminders come back as copy formatted to paste.